**Turning a weekly manual chore into a workflow**

A task that a business owner repeats by hand every week can become a workflow of its own in the Claude for Small Business plugin. The owner performs the job a single time while Claude watches, or explains it in words. What comes out is a reusable skill with a name, which runs when called by that name or on a schedule. This conversion is done by the plugin's `build-agent` skill.